**My labmate says Claude can't do genomic analysis until I hook it up to a research database. Is that true, and what do I really have to provide?**

Your labmate is mistaken: connecting research databases is optional. What Claude does need is your data, uploaded as CSV or TSV files (comma-separated or tab-separated tables). Those files can hold differential expression results, normalized counts, or other quantitative genomics data. With them, Claude can perform computational analysis and generate visualizations. A research database connection is an extra you can add when you want Claude to reach outside sources, such as PubMed for checking findings against the literature.